Two developers on a call about their library's reading-list recommender can't agree on where the endpoint address and secret key are shown. One sees a **Build** menu at the top; the other sees a left pane with **My assets**.

They are using different layouts of the Foundry portal for Claude in Microsoft Foundry, controlled by the **New Foundry** toggle.

With the toggle on, select **Build** in the upper-right navigation, then **Models** in the left pane, and open the Claude deployment. Its **Details** tab shows the **Target URI**, which is the endpoint URL, and the **Key**, which is the API key.

With the toggle off, you are in the classic layout. Models are found and deployed from **Model catalog** in the left pane, and deployments with their endpoint details appear in **Models + endpoints** under **My assets**.